The restock skill in Anthropic's Small Business plugin, which works out what a business should reorder, forbids Claude from inventing three kinds of figures: a sales velocity (how fast an item sells), a lead time, or a stockout date (when an item will run out). When there is too little history to support a figure, the skill has that shortage reported by SKU, the individual stock item.